**Q: Walk me through a single pass of a hand-written Claude tool loop. I keep second-guessing when to make the next API call.**

The call comes last. With the Anthropic Python SDK, one iteration goes like this:

1. Look through `response.content` for the `tool_use` block or blocks, which are Claude's requests to run tools.
2. Run each requested tool in your own code.
3. Add Claude's reply to the history with `messages.append({"role": "assistant", "content": response.content})`.
4. Add a user message whose content holds the `tool_result` blocks, each carrying one tool's output.
5. Call `client.messages.create` again and store what it returns in `response`.

The assignment in step 5 matters because the loop condition, `while response.stop_reason == "tool_use":`, then tests the newest response to decide whether another pass is needed.